**Q: My manager wants measured figures before we touch the advisor tool's `max_tokens`. What did Anthropic observe at each setting?**

Anthropic tested the Claude API's advisor tool (beta), in which an executor model consults a stronger advisor model, on a hard reasoning benchmark with n = 40 per configuration. The cap is the `max_tokens` on the tool definition.

| `max_tokens` | Mean advisor output tokens | Calls truncated |
| --- | --- | --- |
| unset | ~4,200 to 5,900 | n/a |
| 2048 | ~630 to 840 | ~0% |
| 1024 | ~370 to 480 | ~10% |

The 1024 minimum shrank output roughly 10x but cut off about one call in ten. Tell your manager, too, that accuracy differences across the settings were within noise at this sample size, so your own workload needs its own validation.